A seed-and-bulb retailer has a `for` loop that sends catalogue entries to Claude one after another for translation. The developer wants to submit the whole set as one job, but the classes for that don't appear, even with `com.anthropic.models.messages.*` imported.

The Batch API is the feature for this, and its types in the Claude API Java SDK have their own import prefix: `com.anthropic.models.messages.batches`. It is a subpackage of the non-beta messages package. A Java wildcard import doesn't reach into subpackages, which is why the existing line found nothing.

```java
import com.anthropic.models.messages.batches.BatchCreateParams;
import com.anthropic.models.messages.batches.MessageBatch;
import com.anthropic.models.messages.batches.BatchResultsParams;
import com.anthropic.models.messages.batches.MessageBatchIndividualResponse;
```

These lines go next to the retailer's current imports. None of the four names carries a `Beta` prefix, and none is imported from `com.anthropic.models.beta`.